An elevator-maintenance firm's Java developer has borrowed sign-in code from a colleague who works in TypeScript, and the setting that accepts the Okta token is nowhere to be found in his client library.

The setting exists under another name. For Workload Identity Federation (WIF), where an Okta token is exchanged for a short-lived Claude API token, each Anthropic SDK names the option in its own way:

- Java: `IdentityTokenConfig`
- TypeScript: `identityTokenProvider`
- C#: `IdentityTokenProvider`
- Python: `identity_token_provider`
- PHP: `identityProvider`
- Go: `option.WithFederationTokenProvider()`
- Rust: `.identity_token()`

The Java service should pass its Okta token through `IdentityTokenConfig`. Note that the TypeScript and C# names differ only in the first letter's case. Where the option takes a token provider, the SDK calls it each time the Anthropic access token approaches expiry, so the provider should return a fresh Okta token per call.